Owen turns thinking off for a quick classification job on the Claude API. He confirmed beforehand that the model accepts that setting, but the request was rejected anyway, and he wonders whether the check is reliable.

In the beta Models API (`GET /v1/models`), the `disabled` and `between_tools` entries under `capabilities.thinking.types` are false exactly when sending that thinking type gets a 400 from the model. Both types turn thinking off; `between_tools` also returns short updates written between tool calls as thinking blocks. On a model with no thinking support at all, `disabled` is true.

A true value clears only the type itself. A request with either type can still fail for a different reason, such as an effort level that the model does not allow with thinking off. Owen reviews his effort setting next.